At a concert-ticketing company, the monitoring system takes traces at `https://gateway.example.com/custom/traces`. The engineer connecting the Claude-based seat-finder assistant is considering a rewrite rule on the proxy so the path matches what the Claude API expects.

No rewrite is needed. By default, a Claude OpenTelemetry destination delivers to its **OTLP endpoint URL** with `/v1/traces` added. For platforms that receive traces at some other address, the Claude Console form has an optional **Traces endpoint URL**, found under **Advanced** in the **Traces** section. It takes the full URL, here `https://gateway.example.com/custom/traces`, and once it is set the API sends there instead.

One constraint applies: its host must match the host of the OTLP endpoint URL, which is `gateway.example.com` in this case. The field is not requested when a listed platform is chosen as **Provider**.